A consultant is building two packages for Claude. One walks through a sequence of steps with branches along the way, and the other must produce reports in a fixed layout. He wants proven patterns for both before writing.

The skill-creator skill in Anthropic's financial-services repository, a guide for building skills that extend Claude's capabilities, points to two design-pattern files during Step 4, editing the skill. For multi-step processes it says to see `references/workflows.md`, which covers sequential workflows and conditional logic. For specific output formats or quality standards it says to see `references/output-patterns.md`, which covers template and example patterns. The guide describes these files as containing established best practices for effective skill design and says to consult them based on the skill's needs. The consultant's branching procedure matches the first file, and his fixed-layout report matches the second.